`tool_runner` in the Anthropic Python SDK accepts a custom browser driver directly in `tools` and runs the agentic loop for the beta browser toolset. `MyBrowser` is your driver class, `backend` your automation wrapper, and `url_policy` your `navigate` check. With `run_tools_eagerly=True`, a call can begin before the response is complete.

```python
client = Anthropic()
with MyBrowser(backend, url_policy=url_policy) as browser:
    runner = client.beta.messages.tool_runner(
        model="claude-opus-5-6",
        max_tokens=1024,
        tools=[browser],
        messages=[{"role": "user", "content": "Open example.com"}],
        stream=True,
        run_tools_eagerly=True,
    )
    for stream in runner:
        print(stream.get_final_message())
```